The Taplio plugin for Claude, which manages LinkedIn content through conversation, provides eight tools for working with drafts:

```
create_draft
get_draft
list_drafts
update_draft
delete_draft
schedule_draft
unschedule
publish_draft
```

Seven of the names contain the word "draft" or "drafts"; `unschedule` is the exception. Taplio states that nothing goes to LinkedIn until the user has granted Claude permission to schedule or publish.